Volunteers have logged 160,000 free-text sighting notes in a bird-watching app, and the developer wants Claude to pull species and habitat out of each. The first draft puts one request per note into a single giant list for one submission.

The Message Batches API suits the job, since it processes Messages API requests asynchronously at 50% of standard prices, but that list is too long. One batch holds at most 100,000 requests or 256 MB. The notes exceed the request cap, so they need at least two batches, for example two of 80,000.

Size needs a separate check. If each request also carried a photo or a long shared prompt, a group well under 100,000 requests could still exceed 256 MB. The Python splitting code should track both the count and the total size, and make one `client.messages.batches.create` call per group that stays within both caps.